# Decision Guide: Which Waiting Room Symptom Needs Action?

This guide covers two symptoms that can appear in a custom waiting room flow on the Zoom Video SDK for web, where a customer waits in one session and is transferred to a main session. The verdicts come from the Video SDK web troubleshooting guide in the partner-built Zoom plugin (`anthropics/knowledge-work-plugins`).

**Is the console filling with CORS 531 errors to `log-external-gateway.zoom.us`?**

CORS (cross-origin resource sharing) errors are the browser's reports of blocked cross-origin requests. The guide says these repeated errors are usually telemetry-only and do not block the core session or media. The next question decides what to do about them.

**Are joins or media API calls also failing?**

- If not, the guide's advice is to treat the errors as noise.
- If actual join or media API failures accompany them, that advice no longer applies, and the errors should not be dismissed.

The guide's general debugging tips include a snippet that logs session events, which shows the event flow separately from the console spam:

```javascript
// Log all events
['connection-change', 'user-added', 'user-removed', 'peer-video-state-change'].forEach(event => {
  client.on(event, (payload) => {
    console.log(`Event: ${event}`, payload);
  });
});
```

**Was Admit clicked without the customer moving?**

This symptom is a real fault. The guide calls it a "missed" command channel transfer message: the message telling the customer's client to move never reached it. Check the timing of the customer's join against the Admit click. According to the guide, the command channel has no history replay, so a message sent before the customer was fully in the waiting session is lost to that customer.

**Do both symptoms appear together?**

The guide lists them as separate pitfalls. For the stuck customer, the cause it names is the command channel's lack of replay, not the telemetry errors.